**Seeing the whole scope of a multi-file change first**

A refactor that touches many files is easier to judge when its entire scope is visible before anything is modified. In Claude Code, Anthropic's coding agent, the feature for this is plan mode. The keyboard shortcut is **Shift+Tab**, and the developer keeps pressing it until "plan" appears in the mode indicator. Switching modes is the prerequisite step, so it comes before entering the refactoring prompt.